**Q: Launch went fine. What's the recurring cadence for keeping a Claude Cowork rollout healthy?**

Plan for three rhythms after Claude Cowork goes live:

- **Regularly:** share tips and feature spotlights with users. Good subjects include new plugins (bundles of skills, connectors and subagents), patterns for scheduled tasks that run on demand or on a chosen cadence, and Chrome workflows that use Claude in the browser.
- **Monthly:** publish usage updates to leadership using the success metrics you defined for the rollout, which cover whether people are using it, how deeply, and whether it is paying off.
- **Quarterly:** run reviews to assess adoption progress and recalibrate targets.

Announce newly approved connectors as they go live, with authentication directions for any that need individual OAuth setup.